**Could someone show a small working Python example of the `openai` package talking to Claude?**

This one uses Anthropic's OpenAI SDK compatibility layer with Claude Opus 5.6. The client takes your Developer API key from the `ANTHROPIC_API_KEY` environment variable and uses the Claude API as its base URL. The request is an ordinary Chat Completions call with a Claude model name, and the reply text sits in `response.choices[0].message.content`.

```python
import os

from openai import OpenAI

client = OpenAI(
    api_key=os.environ.get("ANTHROPIC_API_KEY"),
    base_url="https://api.anthropic.com/v1/",
)

response = client.chat.completions.create(
    model="claude-opus-5-6",
    messages=[
        {"role": "system", "content": "You are a helpful assistant."},
        {"role": "user", "content": "Who are you?"},
    ],
)

print(response.choices[0].message.content)
```

Compared with a call to OpenAI, the parts that differ are `api_key`, `base_url` and `model`.